Standard Filters, in the `data-context-extractor` example skill from the `data` plugin of anthropics/knowledge-work-plugins, is a block of copy-paste SQL `WHERE` clauses for the fictional ShopCo. The skill's instruction is "Always apply these filters unless explicitly told otherwise". Test, internal and employee orders are excluded, and cancelled and fraudulent orders are excluded for revenue metrics:

```sql
-- Exclude test and internal orders
WHERE order_status != 'TEST'
  AND customer_type != 'INTERNAL'
  AND is_employee_order = FALSE

-- Exclude cancelled orders for revenue metrics
  AND order_status NOT IN ('CANCELLED', 'FRAUDULENT')
```